**Questions newcomers ask about the MCP Financial Services Interest Group**

The Financial Services Interest Group (FSIG) is a Model Context Protocol (MCP) community group concerned with MCP adoption and interoperability in finance.

**I am not listed as a member. Must someone approve me before a call?**
No. Attending and contributing both require no approval, and the calls are open.

**Is the group only for people at regulated institutions?**
Anyone may join. FSIG does extend a particular welcome to contributors from regulated institutions who can describe real-world deployment constraints and help move proposals forward.

**I missed a meeting. Where are the notes?**
Look in the Meeting Notes category of GitHub Discussions. The agenda or a link to it goes up there before the meeting, and notes are added to that same discussion within 48 hours. MCP meeting governance requires this.

**My topic is not among the three in the charter. Is that a problem?**
The listed topics (auditability and operational control, data lineage and citation, and data handling) are examples, and the list is neither exhaustive nor fixed. Community interest shapes how it evolves.

**Will FSIG deliver a data lineage feature because the charter lists that topic?**
The topics are not predefined deliverables. For data lineage and citation, the charter offers a discussion question: whether a reader can trace a reported figure to its filing and reporting period.

**How old is the charter, and has it changed?**
The initial charter was dated 2026-06-25. On 2026-11-20 a clarification was proposed covering problem-first scope, existing-solution discovery and escalation led by Working Groups. That proposal was subject to Core Maintainer approval.